Choosing between two ways of routing support tickets is hard when the only evidence is a pair of raw numbers. A developer may know how often a Claude classification prompt picks the correct intent and what each classification costs, yet still lack a standard for calling either figure good. The missing piece is a set of clear thresholds and benchmarks, which a proper evaluation requires. They allow an empirical, unbiased comparison across many tickets and show which adjustments would bring the router closer to the team's needs.